While wiring a customer-support bot to Claude Opus 4.7, an engineer keeps hunting for the date that he expects at the end of the model's name. Earlier Claude API IDs, such as `claude-haiku-4-5-20251001`, had one, so he assumes he is looking at a shortened form.

There is no date to find. From the Claude 4.6 generation onward, Claude API model IDs follow a dateless format, in which the bracketed minor version is left out for major-version releases:

```text
claude-{name}-{major}[-{minor}]
```

The ID for his bot is therefore `claude-opus-4-7`, complete as written. Its neighbors follow the same pattern: `claude-sonnet-4-6` for Claude Sonnet 4.6, `claude-opus-4-6` for Claude Opus 4.6 and `claude-opus-4-8` for Claude Opus 4.8. Each of these strings is the canonical ID of its release and maps to one fixed snapshot of the model.